`./scripts/mock` lets a contributor to anthropics/anthropic-cli run the repository's mock server on their own. This is the server, set up from the OpenAPI spec, that the tests run against.

```sh
$ ./scripts/mock
```

The repository's `CONTRIBUTING.md` gives one example of when this is useful: running `ant`, the Claude Platform CLI, against the mock server manually.